**Why a developer's Default-model restriction can be ignored**

On a machine where the organization has deployed managed settings of any kind, a developer cannot control from personal or project files whether Claude Code's **Default** model must come from the `availableModels` allowlist. The key responsible, `enforceAvailableModels` (Claude Code v2.1.175 or later), is then taken only from the managed source, and copies in user, project or local files are ignored. Without managed settings, those files are valid places for it.